**Chat UI question: people keep hitting send while the agent is mid-tool-call. Can that text ride along with the tool output?**

Usually, yes. With the Claude API, add it to the user message that carries the `tool_result` blocks, as a text block after the last one, before you send that message:

```json
{
  "role": "user",
  "content": [
    { "type": "tool_result", "tool_use_id": "toolu_01", "content": "2 failed, 48 passed" },
    { "type": "text", "text": "Skip the slow tests." }
  ]
}
```

Two cases rule this out. If the turn also called a server tool that has no result yet, or used programmatic tool calling, that message must hold only `tool_result` blocks. Hold the text and add it to the next user message. On models with preserved thinking, editing a message after sending it can invalidate later thinking.